# Code review: a model allowlist for Claude Code on Amazon Bedrock

The change under review edits managed settings for a team that runs Claude Code on the Amazon Bedrock Invoke API in a `us-*` region. Its goal is to keep the startup model checks, which test whether the account can use the models Claude Code plans to run, and their fallback within two approved models.

```json
{
  "availableModels": ["us.anthropic.claude-opus-4-8", "us.anthropic.claude-sonnet-4-5-20250929-v1:0"]
}
```

**Comment 1: add the enforcement setting.** Restricting the checks and their fallback to the list takes `enforceAvailableModels` in managed settings. It applies on the Invoke API and needs Claude Code v2.1.287 or later, so confirm the team's versions.

```json
{
  "availableModels": ["us.anthropic.claude-opus-4-8", "us.anthropic.claude-sonnet-4-5-20250929-v1:0"],
  "enforceAvailableModels": true
}
```

**Comment 2: the ID format is right.** Each entry is compared with the inference profile ID that the checks would send, region prefix included. This list permits Opus 4.8 and Sonnet 4.5 where models resolve to `us.` profiles.

**Comment 3: revisit the list before reusing it elsewhere.** For its built-in default models, Claude Code prefers `us.` in `us-*` regions, `us-gov.` in `us-gov-*` (AWS GovCloud), `eu.` in `eu-*`, `apac.` in `ap-*`, and `global.` everywhere else. That prefix is only a preference, so write the entries in the IDs that the deployment really resolves to.

**Comment 4: custom IDs keep their prefix.** Claude Code leaves `modelOverrides` values untouched, along with any inference profile ID or ARN that the team configures itself. Anthropic-format model IDs follow the `/model` picker's mapping.